**Q: My Python agent keeps rerunning a status command in a loop to see whether anything changed. Is there a way for Claude to just get told when something happens?**

Yes, the `Monitor` tool does this. In the Claude Agent SDK for Python, `Monitor` starts a background source and hands every event it produces to Claude, so Claude reacts as things happen and doesn't need to poll.

Two kinds of source exist. `command` runs a script and treats each stdout line as an event. `ws` opens a WebSocket and treats each text frame as an event; it needs Claude Code v2.1.195 or later. A single `Monitor` call must contain exactly one of the two, never both and never neither.

```python
{
    "command": "tail -f build.log",
    "description": "Watch the build log",
}
```